A production planner has no scheduled reports yet, only a spreadsheet she downloaded this morning. She drags it into the conversation and asks whether that is good enough to begin.

For the `onboarding` skill of the Claude for Manufacturing plugin, it is. A dragged-in file is a valid first-run source. Claude is to confirm it the same way as any export, one file at a time, and record its cadence as "manual, not scheduled". The skill then has Claude explain the consequence in one line:

> "That works today. The morning pulse runs on its own overnight, so it needs this file landing on a schedule or a live connector — here's the export spec for IT."

The export spec is a request that the plant's IT can implement, and it is the path from a manual file to a scheduled one.